An e-learning tool has Claude build interactive quiz pages along with an answer key, a printable handout and a diagram. Reviewers currently open four programs to check one test case.

A hillclimb `report.html`, rendered from a `state.json` in the hillclimb state schema v2, can display all four. Each artifact is listed as an `Attachment`, and its `kind` decides the presentation. The quiz page, as `html`, loads in a sandboxed scrollable iframe. The handout, as `pdf`, appears in a scrollable embed through the browser's native viewer. The diagram, as `svg` or `image`, renders inline. The answer key, as `json`, sits in a `<pre>`, the same treatment that `text` and `code` receive. Because the model wrote these files, they go in the `attachments` of a `Turn`. Paths under 2 MB are inlined at build time, and larger ones become a download chip.